Everything already learned about a drug in humans gets collected in one place when Claude drafts a protocol. That runs from Phase 1 findings (first-in-human, dose escalation, maximum tolerated dose or recommended Phase 2 dose, safety, PK/PD) through any Phase 2 efficacy signals and target-population safety in the indications studied, to any approved indications and ongoing trials in other indications, cited by NCT registration number. The clinical-trial-protocol skill in anthropics/healthcare names this part Prior Clinical Experience.